Hana writes a cooking newsletter on a Pro plan. She wants Claude to keep using the notes and chats from the phone-to-computer feature that is ending, but she has never seen the new version of projects in her account and assumes she must wait for it.

She doesn't have to wait. For Dispatch, the retired limited beta feature in Claude Cowork, the "Copy to project" option is offered on Pro, Max, and Ultra plans, except for accounts with zero data retention or other compliance restrictions. It creates a private project called "Claude Dispatch" and uploads the data from her computer to her Claude account. Copying turns on the new version of projects (beta) for her, which can take a few minutes.

The button is in Claude Desktop under Settings > Desktop app, on the "Dispatch is going away" card, for at least 30 days after her notice appears.